**Claude made two calls in one response: a quick lookup and a slow test run. How do I background only the slow one?**

Answer both in the same `user` message, as with any multi-call response, and give the slow one a running result as its first result. That `"status": "running"` block is what makes a call async on the Claude API:

```json
{
  "type": "tool_result",
  "tool_use_id": "toolu_01",
  "content": "Started job 12. The tests are still running.",
  "status": "running"
}
```

The lookup gets its normal `tool_result` beside it. This works only if the test runner is a custom tool, because no other kind of call can be async. You also need a model that supports async tools, and the wait tool declared in `tools`. The test output goes out later as a late result.